Impel set a company record for business review output with Claude's help, according to Anthropic's customer story. Impel, which builds vertical AI solutions for automotive dealers and OEMs, has Claude draft the brief for each monthly business review from Snowflake, surfacing the moments worth spotlighting. With those drafts, the account team delivered close to 1,000 reviews in a single week.